Claude Managed Agents for Amazon Bedrock was evaluated by a customer quoted in Anthropic's public preview announcement, which said the service let it run an advanced agent platform inside AWS controls it already relied on, such as IAM roles, VPC (virtual private cloud) endpoints and endpoint policies. The customer reported: "In our evaluation, agents ran in a closed VPC with no internet access, and asynchronous business workflows with human approval resumed correctly after waiting overnight."